Nadia's team at a furniture retailer has a Claude prompt on Claude Platform that drafts answers to product reviews, with several of their own replies included as examples. She ran it on five new reviews and read each result by eye. The store gets hundreds of reviews, and she can't read drafts for all the kinds that might arrive.

Checking a few replies by hand is a good start. To test the prompt on many more messages, she should use an eval, which is a test that measures Claude's replies against goals she sets. Nadia's goals might be that replies stay short, keep the store's tone and borrow no details from the examples.

The Introduction to evals course on Claude Academy shows how to do this.